**Watching a subagent live in a Claude Code stream**

Progress from a subagent or forked skill shows up in Claude Code's `stream-json` output as the work happens, in the cases where Claude launched the run from the main conversation with a tool call. To link those live messages to their origin, compare each message's `parent_tool_use_id` with the IDs of earlier `tool_use` blocks. A subagent's messages match the Agent `tool_use` block that started it, and a forked skill's messages match its Skill `tool_use` block.